**The `configs` array of `agent_toolset_20260401`**

In Claude Managed Agents (beta header `managed-agents-2026-04-01`), an agent's toolset has the type `agent_toolset_20260401` and holds a `configs` array of per-tool entries. A domain list placed on the `web_search` or `web_fetch` entry decides which sites that tool can reach. This Python value goes in the agent's `tools` list:

```python
{
    "type": "agent_toolset_20260401",
    "configs": [
        {"name": "web_search", "allowed_domains": ["arxiv.org"]},
    ],
}
```